**Q: We already have Zoom RTMS working for meetings. I assume webinars and Video SDK sessions will each need their own WebSocket protocol code?**

They won't. The RTMS reference in the Zoom plugin (anthropics/knowledge-work-plugins, partner-built folder) says the two-phase design, a signaling WebSocket for control plus a media WebSocket for data, is identical across all RTMS products: meetings, webinars and Video SDK sessions. Two things vary at the start: the name of the initial webhook event and the ID field in its payload. Meetings and webinars use `meeting_uuid` (webinars do not use `webinar_uuid`), and Video SDK uses `session_id`. After the connection is up, the signaling and media protocols are the same for every product.